Nothing serves the tool, or the call is waiting on your approval: those are the two explanations for a custom tool call that hangs without a result in a self-hosted sandbox under the Claude Managed Agents beta. The first means that neither a worker nor a client handles that tool. The second means the call needs your tool confirmation. Either way, the session reports status `idle` and stop reason `requires_action`, so that state alone doesn't say which cause applies.